**Our router decides per message whether Claude needs web search**

*A small classifier includes the tool for news questions and omits it otherwise. I believed omitting unused tools was always the thrifty choice with prompt caching.*

That belief misses a cost. On the Claude API, toggling the web search tool invalidates the system and messages caches, so your app gives up those two cached levels each time the router changes its decision between requests. Leaving the setting the same from one request to the next avoids this particular invalidation. On models with preserved thinking there is a further hazard: adding web search edits the tools and invalidates later thinking blocks, so a request that sends them back can get a 400 error. Appending a message to change tools avoids it.